Two weeks of work are penciled in for an electronics distributor's new project: a button in the sales-training portal that emails reps a link to join Claude. The company's single sign-on system already creates Claude accounts for employees without anyone asking.

That existing setup rules out the button. A Claude Enterprise organization whose identity provider (the corporate login system) provisions users automatically cannot create invites through the Admin API. The restriction on `POST /v1/organizations/invites` covers both forms of automatic provisioning, JIT and SCIM. It depends on how the organization is set up, so adding scopes to the Enterprise Admin API key does not lift it.

The developer should confirm whether the organization uses JIT or SCIM provisioning before writing any invite code. If it does, new reps come in through the identity provider, and the portal should drop the invitation step.